**Q: Admin here. Now that interactive connectors can open the full tool in Claude and Claude can edit in it, do my restrictions on connector tools work differently?**

They work as they did before. Anthropic's changelog says that with this update, which lets interactive connectors open the whole tool in Claude where the connector supports it, admins can restrict a connector's tools the same way they already do. On the user side, when someone asks Claude to change a page, row, or file open in the tool, they approve those actions the same way they approve a connector's actions.